Unified Claude, the public beta that Anthropic announced on October 8, 2026 to combine chat and Cowork, is off by default. Turning it on is a job for an Owner or Primary Owner. That person opens Organization settings > Capabilities and enables the setting labeled "Chat and Cowork unified (beta)". The setting applies to the whole organization, and the beta is offered on Team and Enterprise plans.